Kenji, a site reliability engineer at a travel booking company, has been asked to host the service that will manage his colleagues' AI coding tool. His first question is practical: what does he need to provision?

For the Claude apps gateway, the list is short. The gateway runs as a single stateless container on Linux, and a PostgreSQL database backs it. Kenji therefore plans for two pieces: a Linux environment that runs the one container, and a PostgreSQL database. Hosting falls to his team because the gateway is self-hosted. Once running, it acts as the control plane, or central management layer, for the company's Claude Code deployment on Amazon Bedrock, Google Cloud, or Microsoft Foundry, providing corporate SSO login, centrally enforced policy, role-based access, and per-user cost attribution.